**`HTTP 403 Forbidden` keeps appearing in our tunnel client log. Where should I look first?**

If your organization has a Claude IP allowlist, check whether it includes the egress address that the client connects from. For a Claude Enterprise MCP tunnel, Anthropic checks that address at two points, and a missing entry produces a symptom at either one:

- When setup runs, it fails with 403.
- When the tunnel client connects, it logs `HTTP 403 Forbidden`.

Your message matches the second. The fix is for an Owner or Primary Owner to add the egress address of each cluster, host, or forward proxy that the tunnel uses.